**Event streaming in Claude Managed Agents**

Claude Managed Agents (beta) streams events so that an application receives real-time updates while the agent works. Events are the messages exchanged between the application and the agent, including user turns, tool results, and status updates. With the Python SDK, an application opens the stream for a session (a running agent instance), sends its user event after the stream opens, and iterates over what arrives. Here `client` is an `Anthropic()` client and `session` already exists:

```python
with client.beta.sessions.events.stream(session.id) as stream:
    client.beta.sessions.events.send(
        session.id,
        events=[
            {
                "type": "user.message",
                "content": [{"type": "text", "text": "Write a Fibonacci script"}],
            },
        ],
    )
    for event in stream:
        print(event.type)
        if event.type == "session.status_idle":
            break
```